**Three failures as a commerce UI grows**

Reliability falls as nested components are added, every new component swells the system prompt while each edit risks regressions elsewhere, and conversation history ends up readable only by one parser. These three problems appear when a commerce agent, whose responses are mostly UI components instead of text, has to emit a schema through homemade markup. The reliability problem arises because the model has more training on tool calls than on a team's own tags. Anthropic's "A guide to the anatomy of effective commerce agents" attributes all three to prompting for custom tags and parsing them client-side.